**Q: New to this. Can I validate a particular branch or commit of my plugin marketplace, and what gets checked if I don't pick one?**

Use the optional `ref` body parameter (a string or null) on the Validate Plugin Marketplace Repository endpoint, `POST /v1/organizations/plugin_marketplaces/validate_repository`. A branch name validates the tip of that branch, and a full 40-character SHA validates that commit.

```json
{
  "repository_url": "https://github.com/example-org/example-marketplace",
  "ref": "main"
}
```

Leave `ref` out and the endpoint reads whichever branch a synchronization into claude.ai would read, usually the repository's default branch. When that turns out to be a different branch, the report's own `ref` field names it. The endpoint is in the Plugins API, available to Claude Enterprise organizations without HIPAA readiness enabled.